Every link matters to the librarian who commissioned a Ruby agent that gathers web pages on local history. Her developer wants to condense the agent's long conversations while telling the summarizer which details must survive.

The Anthropic Ruby SDK's beta tool runner accepts such directions. Its `#compact_before_next_turn` method schedules a compaction, which replaces the messages with a summary, and it takes the same config as the `compaction:` param of `messages.create`. That config can carry custom summarization instructions:

```ruby
runner.compact_before_next_turn({type: :summarize, instructions: "Keep the page URLs found so far."})
```

The runner must be created with `betas: ["compact-2026-09-04"]`, since it does not add the beta itself. Calls do not queue up: calling the method again before the compaction runs replaces the pending one, so the instructions from the latest call are the ones that apply.